**Postmortem: a settings screen that turned model labels into model IDs**

*What happened.* An internal writing tool showed users a dropdown of Claude models by their readable names. When a user chose one, the backend built the model ID by lowercasing the label and replacing spaces with hyphens. Requests to the Claude API for Claude Opus 4.8 then failed with an API error.

*Cause.* The backend constructed an ID. The Claude API needs the exact published ID, and an incorrect one produces an error. The label for this model contains a dot, while the ID that requests use is `claude-opus-4-8`, so the transformed label did not match.

*How it was confirmed.* The on-call engineer asked the Models API for the model's record over raw HTTP. The call needs two headers, one carrying the API key and one carrying the API version:

```bash
curl https://api.anthropic.com/v1/models/claude-opus-4-8 \
  -H "x-api-key: $ANTHROPIC_API_KEY" \
  -H "anthropic-version: 2026-10-21"
```

The response kept the two names in separate fields: `"id": "claude-opus-4-8"` and `"display_name": "Claude Opus 4.8"`. It also listed the model's token limits and supported features.

*Fix.* The dropdown now stores both fields. It shows `display_name` to the user and sends `id` in requests. The Python backend gets them from the same Models API through the SDK, where `client.models.list` enumerates models and `client.models.retrieve` fetches one.

*Follow-up actions.* The string-building function was deleted. Any ID written into configuration must be a published one, never a guess, and the alias is preferred where a model has one. Engineers who want the latest information query the Models API or read the Models Overview page.